**`Anthropic::Beta::BetaModelInfo` and `Anthropic::ModelInfo`**

`Anthropic::Beta::BetaModelInfo` is the Ruby class that describes a Claude model when it comes from `client.beta.models`. `Anthropic::ModelInfo` is its counterpart for `client.models`, the non-beta methods. The other Claude SDKs for API version `2026-10-21` follow the same split under the names `BetaModelInfo` and `ModelInfo`. Because the non-beta methods no longer take `betas`, a call that needs beta headers moves to the beta namespace, and its results arrive as the beta type.